Developers who hit a problem with the Zoom Video SDK UI Toolkit (Web) and want a quick diagnosis can find a short list of symptoms and fixes on a page called "Common Issues". The symptoms include CSS that doesn't load, "window is not defined" errors, and a session that doesn't join. The page belongs to the ui-toolkit skill of the Zoom plugin, a partner-built plugin for Claude that lives under `partner-built/zoom-plugin` in the GitHub repository anthropics/knowledge-work-plugins.